**Inviting someone to an organization by email with the Claude API**

To ask a person to join an organization through Anthropic's Claude API, a caller sends a POST request to `/v1/organizations/invites`. The invitation is made by email, so the person being invited is identified by an email address. This endpoint is named Create Invite, and it is one of four operations in the organization Invites resource.